A bookkeeping assistant automatically emails customers a "please reconnect" link whenever renewing their Claude credentials is rejected. One morning the email goes to every customer at once.

With Linked billing in Claude Platform OAuth (beta), `invalid_grant` on a token refresh means that the refresh token can't be used now. Stop refreshing that customer. The response doesn't say why, and there are three usual causes:

1. The customer's organization is suspended. Keep the token and leave the customer linked.
2. Something on your side, such as an archived workspace, when every customer's refresh gets `invalid_grant` at the same time.
3. The token expired or was already used, the connection ended, or its workspace was archived. The customer must link again.

Check the first two before relinking anyone. The bookkeeping team's pattern fits the second cause, so the reconnect email should wait on those checks.